**What is `computer_toolset_20260801`, and which beta header do I send with it?**

You send none: the toolset requires no `anthropic-beta` header. The README of the Anthropic Computer Use Demo (anthropics/claude-quickstarts) describes `computer_toolset_20260801` as the most recent shape of Anthropic's computer use tool. It declares the computer tool as a *toolset*, meaning a single nameless entry in `tools[]` that declares one member tool per computer action, such as `left_click` or `screenshot`. The earlier dated versions, API types `computer_20241022` through `computer_20251124`, differ on both counts. They keep one `computer` tool with an `action` parameter, and they keep their respective beta headers.